**Decision Guide: A Zoom Video SDK App on macOS Is Misbehaving**

Before deep debugging, open the Video SDK macOS 5-Minute Preflight Runbook. It is the file `skills/video-sdk/macos/RUNBOOK.md` in the partner-built Zoom plugin for Claude, inside Anthropic's knowledge-work-plugins GitHub repository. Two parts of it help narrow down a fault: a set of quick probes and a fast decision tree.

**Start with the three probes.** The runbook asks for each of these outcomes.

- Token issuance and the join flow succeed once from end to end.
- Audio and video publish-subscribe operations complete with the expected callbacks.
- Leaving and rejoining works without leaked listener or stream state.

**Then match the symptom to a branch of the decision tree.**

*If the join fails immediately,* the runbook points to two suspects. The token may be invalid or expired, or there may be a mismatch in the session fields.

*If media state is stuck,* look at the event listeners, where the issue may be how they are bound or the order involved. The other possibility on this branch is a permission or device problem.

*If behavior became inconsistent after an update,* the runbook's answer is a version mismatch between the wrapper and the native SDK.

The first two branches each name more than one possible cause, so the tree tells a developer where to look rather than settling the question. An immediate join failure, for instance, calls for examining both the token and the session fields.